A connector lists its tools again mid-conversation, or a developer alters a tool definition and keeps its name. Both events change something already sent to the Claude API, and on preserved-thinking models like Claude Fable 5.1 the API requires earlier thinking blocks to match the tools they were produced with. One escape is the rename-and-withdraw form, which seldom repays the effort. Apart from that, no natural way to make these changes purely by appending is available outside the `inline-tools-2026-09-15` beta, on the platforms that offer it.